A platform engineer keeps an internal catalog that maps each outbound API path to the features and data-handling terms associated with it. A new entry comes from a subtitle editor in which Claude writes long caption files into a tool, with lines appearing as they are generated. He needs to know which path to record.

The editor relies on fine-grained tool streaming, which relays tool input without server-side buffering or JSON validation once a user-defined tool has `eager_input_streaming` set to `true` and the request streams. Its data-handling terms apply to the Messages API endpoint `/v1/messages`:

| Item | Status for `/v1/messages` |
| --- | --- |
| Zero data retention (ZDR) | Eligible, with restrictions for Covered Models |
| HIPAA | Eligible |

The catalog entry should carry the Covered Models restriction alongside the ZDR status. It is also worth flagging that the streamed input can be incomplete or invalid JSON.